**Removing the default Claude Code managed settings**

To remove its stored default Claude Code managed settings, a Claude Enterprise organization enabled for the Claude Code Managed Settings API beta posts to the update endpoint with `null` in place of the settings document. The call uses an organization-level Admin API key with the `write:claude_code_managed_settings` scope and goes to `POST /v1/organizations/claude_code/managed_settings/rbac_group_default`.

```bash
curl https://api.anthropic.com/v1/organizations/claude_code/managed_settings/rbac_group_default \
    -H 'Content-Type: application/json' \
    -H 'anthropic-beta: ce-claude-code-managed-settings-2026-10-06' \
    -H "Authorization: Bearer $ANTHROPIC_API_KEY" \
    -d '{"settings": null}'
```